**I thought Claude only took JPEG and PNG pictures. Do I have to convert my WebP screenshots before uploading them?**

No conversion is needed. Claude supports four image formats for upload: JPEG, PNG, GIF and WebP. Your WebP screenshots can be attached as they are, and the same goes for GIF files, so the list is twice as long as you remembered. An image saved in some other format falls outside the supported set, and converting it to one of these four brings it back within what Claude accepts. For chat uploads, also keep the picture at or under 8000x8000 pixels.